Recordings from a language tutor's meeting bot keep skipping, and the contractor who built it finds that each incoming picture is converted, compressed and written to disk the moment it arrives. In the Zoom Windows Meeting SDK, frames reach the app through the `onRawDataFrameReceived(YUVRawDataI420* data)` callback, and heavy work there may drop frames. The Zoom plugin's raw video capture guide contrasts the fast and slow approaches in one example:

```cpp
void onRawDataFrameReceived(YUVRawDataI420* data) {
    // Fast: Just save to buffer/queue
    frameQueue.push(data);  // Process in separate thread
    
    // Slow: Heavy processing here
    ConvertToRGB(data);     // May drop frames!
    EncodeToH264(data);
    SaveToDisk(data);
}
```

The fix is to keep only the fast part in the callback: queue the frame, return, and move RGB conversion, H.264 encoding and saving to a separate thread.